A Claude for Government member who is signed out and finds both role and seat tier reset may have been moved to another organization. Since release 2026.10.21.2, an existing member can be moved into their provisioning rule's organization with no prior sign-in, and that move causes the sign-out and both resets. The feature that performs the move is directory sync, known as SCIM.